To check privately whether Claude is still busy with a task in Slack, send `@Claude !status`; nobody else can see the response. A session that has stalled or picked up the wrong context is reset with `@Claude !restart`. The link to a channel's Configure page comes back from `@Claude !configure`. Silencing one thread takes `@Claude !mute`, reversed by `@Claude !unmute`, and it deliberately covers that thread only. These belong to the short list of Claude Tag commands, along with `!fork`, `!help`, `!feedback` and `!scheduled`, and each needs the mention plus the exact word.